**Decision Guide: Does the Merchkit Plugin for Claude Fit Your Team?**

Merchkit's Claude marketplace listing presents it as an AI-Native product catalog (PIM / PXM / Product Feed / Agentic Commerce Optimization) built for agentic commerce. These questions compare a team's situation with what that listing states.

**Is your team in the stated audience?** Merchkit names ecommerce teams at brands, distributors or retailers, with catalogs of 500 to 5M SKUs sold across marketplaces, retail partners and AI shopping surfaces.

**Do you want to work on live data?** The listing says that connecting Merchkit to Claude puts the live catalog into the conversation, without exports, spreadsheets or tab switching.

**Does your work include catalog structure?** The plugin manages taxonomy and schema. Users can inspect and edit attribute definitions, acceptable values, AI generation instructions and attribute classes.

**Do several people edit the catalog?** Changes to the product catalog can be tracked and audited across team members.

**Should an agent look without editing?** Merchkit says permissions are scoped at the moment of connection, which allows read-only access for an agent that should only inspect the catalog. It also says every tool is workspace-scoped and applies the same validation as the Merchkit API.

**Can you meet the requirement?** A Merchkit account is needed. The connection itself is one click through OAuth, and no API key has to be created or pasted. If you later decide against the plugin, access can be revoked at any time under Settings → API keys → Connected apps.